**Q: One of our repos dropped out of Claude Code Review and I'd like to see the change history. Which events should I pull?**

Start with `claude_code_review_repository_removed`, which the Claude Compliance API (`GET /v1/compliance/activities`) records when a repository is removed from the org-level Claude Code Review configuration. Its counterparts are `claude_code_review_repository_added` for adding one and `claude_code_review_repository_updated` for a change to a repository's configuration. Also check `claude_code_review_config_updated`, which records Claude Code Review configuration being enabled or disabled for an org. A fifth type, `claude_code_review_promo_enrolled`, concerns promotions: an organization admin enrolled the organization in a Claude Code Review promotion, for example by claiming promotional credits.